**Why an admin sends email domains to Anthropic**

Telling the Anthropic account team or support which email domains employees sign in with lets Anthropic turn on Microsoft sign-in for those domains. An organization has to make this request, and Anthropic has to act on it, before any employee can sign in. The step is part of preparing an Enterprise plan organization for Claude for Intune, the managed version of Claude for iOS that signs in with Microsoft only.